**Claude's GitHub integration after repository access is lost**

Claude's GitHub integration stops showing a repository's contents once you lose access to that repository. In any Claude project where it had been added, you can no longer view what it contains, and the repository preview is removed. The conversation history is maintained, so it does not go away with the preview.